**Connection Info panel (MCP Inspector web client)**

The Connection Info panel in the web client of the MCP Inspector reports where OAuth stands for a Model Context Protocol (MCP) server connection. It lists five things: the authorization status, the client registration type, the client ID, the scopes that were granted, and the access token. After an OAuth flow finishes with dynamic client registration, for instance, the panel shows the dynamically registered client together with its granted scopes.